An organization that creates a Claude Platform workspace for every project can hold 1,000 of them before it must ask its account team for more. The count leaves out any workspace that has been archived, and it also leaves out the organization's default workspace. For example, an organization with 990 active workspaces that it created, 200 archived ones and its default workspace is counted at 990. The figure of 1,000 is the default per-organization workspace limit.